**Some of our threads mix Claude Opus 5.5 and Claude Sonnet 5.5 turns. Which model can take over and read everything? I assumed Claude Fable 5.1.**

Claude Fable 5.1 covers only part of it. It and Claude Mythos 5.1 read Claude Opus 5.5's thinking blocks but not Claude Sonnet 5.5's, so the Sonnet blocks would be dropped from the call as `model_binding_mismatch` while the request succeeds.

Claude Fable 5.2, Claude Mythos 5.2, Claude Opus 5.6 and Claude Sonnet 5.6 each read blocks from both Claude Opus 5.5 and Claude Sonnet 5.5. A move from Claude Opus 5.5 to Claude Fable 5.2 was observed on the Claude API on 2026-11-25 returning `input_transformations` as `[]`, with nothing dropped. Model switches behave the same on every platform that offers both models.